**Three retry mistakes and the reason each one produces**

A retry that tries to redeem a Claude API refusal's fallback credit (beta) can miss because of what it sent, and it can be corrected while the token's 5 minutes last.

- A message, field or beta was changed from the refused request. Put it back, or drop the added assistant message. The `reason` is `body_mismatch`.
- Settings were sent that the fallback model doesn't accept. Delete those listed in `remove_to_redeem`. The `reason` is `variant_fields_present`.
- The response wasn't continued although server tools had run. Include the refused `content`. The `reason` is `continuation_only`.